**I just saw that the Claude model I use every day has been deprecated. I figured I'd keep using it until the last day and worry about switching afterwards. Is that reasonable?**

Anthropic suggests the opposite timing: start experimenting with newer Claude models as soon as possible once a deprecation is announced. The goal is to identify the best alternative before the older model is retired and you lose access to it. Testing early means you can try different models, and run side-by-side comparisons on the prompts and conversations you care about most, while retirement is still ahead of you. You then reach the retirement date already knowing which Claude model you will move to.